A stochastic simulator running without a fixed seed makes two otherwise identical runs of a Claude eval disagree, and the disagreement reveals nothing about the system being tested. Timestamp-dependent paths, unseeded randomness and unordered iteration that feeds the model or grader add noise in the same way. Pinning seeds, sorting whatever is order-sensitive and running with the sampling parameters planned for production together make up what is called a deterministic setup.